**Q: What do I actually have to do in the "Your Personal AI Use Policy" exercise?**

This exercise, in the "Putting It All Together" lesson of Claude Academy's AI Fluency for Creative Work course, has you assemble everything you have built into one living policy. The steps are:

1. Decide the role AI plays across your modes of work.
2. Set your disclosure commitments by audience.
3. Name the triggers that will make you revisit the policy.
4. Stress-test the policy against three real situations.
5. Sign it.

The stress test comes after the first three steps and before your signature.